Marta runs a small translation business and has just connected a Discord bot to Claude Code with the Discord plugin from anthropics/claude-plugins-official. She wants to know where its access rules are saved, and she worries because she never wrote any settings.

The plugin keeps its access configuration in one file:

```
~/.claude/channels/discord/access.json
```

Marta does not need to create it before her first message. When the file is absent, the plugin acts as though the policy were `pairing` with empty lists. Nobody is approved yet, so the first direct message triggers pairing: the sender receives a 6-character code and the message is dropped. Marta approves the code from her Claude Code session with `/discord:access pair <code>`, and later messages from her account pass through.